When a Mac user speaks a message to Claude instead of typing it, what gets sent is the transcribed text, included in the message just as typed words would be. With the Caps Lock voice shortcut enabled, one press starts the live transcription and a second press stops it, after which the user reviews the text and clicks the arrow to send it. This speech-to-text input is the voice dictation capability of quick entry in Claude Desktop, available on macOS 14 or later.